**`.claude-plugin/plugin.json`, the manifest of a Claude Code mod**

`plugin.json` is the manifest of a Claude Code mod, and it is saved in the `.claude-plugin` directory inside the mod's own directory. For a mod called `gallery`, the full path is `gallery/.claude-plugin/plugin.json`. This example manifest gives a name, a version, a description and an author, and the author is an object with its own `name`:

```json
{
  "name": "gallery",
  "version": "0.1.0",
  "description": "Opens a pane that draws one sample",
  "author": { "name": "Your Name" }
}
```